A new hire at a ski-resort booking company was invited to the Claude Console organization the day he signed his contract. He started a month later and found that the invitation no longer worked. The developer who automated the invites went looking for a setting to extend their lifetime.

There isn't one. Organization invites, which the Admin API manages along with members, workspaces, and API keys, expire after 21 days, and that period isn't configurable. A month's gap is longer than the window.

The fix is in the timing: trigger the invite from the start date, within 21 days of when the person will accept it, and send a new one if it lapses. In a Claude Console organization, inviting a member is a sensitive action that by default accepts only an access token with the `org:admin` scope. The same automation can delete pending invites that are no longer needed.